Which dated version of the Claude API do our requests use? A reviewer leaves that question on a pull request for a bicycle-repair booking assistant. The author never picked a date and only changed the Python client library's version in the requirements.

The major version of the `anthropic` Python SDK settles the answer:

| SDK line | API version sent |
|---|---|
| 1.x | `2023-06-01` |
| 2.x | `2026-10-21` |

The pull request moves the project from 0.x to 1.x, so its requests will carry API version `2023-06-01`. Going on to 2.x would switch them to `2026-10-21`, and that move follows a separate API-version migration from the 0.x to 1.x upgrade. The author replies with the 1.x date and confirms that the requirement keeps the project below 2.x, for example with the specifier `>=1,<2`.